`-target` limits `terraform destroy` to the seven roles and their policies, which is how you end Anthropic's access to an Enterprise Frontier Safeguards (EFS) S3 bucket. Read "Stop using your bucket" first, then use your original region and values, adding `user_profile_id` if you applied with it:

```bash
AWS_REGION=us-east-1 terraform destroy "-target=aws_iam_role.anthropic" \
  "-target=aws_iam_role.transcripts_and_review" \
  -var "bucket_name=<bucket name>" -var "organization_id=<organization id>" \
  -var "region=us-east-1"
```

Warnings about `-target` are expected, and applying again with the same values recreates the roles. The bucket, lifecycle rules and key survive: transcripts and review files still expire, while retained data stays until you delete it.